`BetaManagedAgentsDeletedSession` is the object returned by Delete Session (Amazon Bedrock), the Claude API beta endpoint called with `DELETE /anthropic/v1/sessions/{session_id}`. The object serves as confirmation that a Managed Agents session has been permanently deleted. An example of it:

```json
{
  "id": "sesn_011CZkZAtmR3yMPDzynEDxu7",
  "session_id": "sesn_011CZkZAtmR3yMPDzynEDxu7",
  "type": "session_deleted"
}
```

Its `id` field is deprecated in favor of `session_id`.